**How far back does vendor-check dig in email and chat, and what does it look for in file storage?**

In Anthropic's Legal Productivity Plugin, the vendor-check skill uses different windows for email and chat. For connected email, it searches contract-related emails from the last 6 months, along with NDA or agreement attachments and negotiation threads. For connected chat tools such as Slack or Teams, it looks for recent mentions: contract requests involving the vendor, legal questions about the vendor, and relevant team discussions from the last 3 months. In connected document storage such as Box, Egnyte or SharePoint, the targets are executed agreements, redlines and drafts, and due diligence materials.